**Does deleting a Slack channel through the Claude Tag API switch Claude off in it automatically?**

No. The Claude Tag API (beta, Claude Enterprise organizations only) expects Claude to be off before the removal. Set `enabled` to false on the channel, and then remove it. While the channel's own setting or an inherited one still turns Claude on, the request fails with status `400` and the code `slack_channel_enabled`:

```text
id: Claude is on in this channel; set `enabled` to false on the channel and then remove it
```

An inherited setting can therefore block the removal even when the channel has no setting of its own that turns Claude on. One group is exempt: organizations under a restricted compliance configuration, such as zero data retention, can remove a channel while Claude is on in it.